While planning how a Claude agent will reach a private sensor-data MCP server, a developer at a greenhouse automation company starts brainstorming hostnames. He assumes he must choose the address himself and that any label can wait.

With MCP tunnels on Claude Platform (research preview, access by request), it's the other way around. He must supply a name, and the domain is given to him. On the **MCP tunnels** page in the Claude Console, he clicks **New tunnel** and types the name in the **Create tunnel** dialog box. The name is required, and it identifies the tunnel in three places: the tunnel list, the detail page, and the agent MCP server picker.

A domain of the form `abcd1234.tunnel.anthropic.com` is assigned automatically. Because teammates will see the name in the picker, he enters something recognizable, such as "greenhouse-sensors".